**There are two AWS options and two Google Cloud options for Claude. Which ones need special steps to offer Enterprise Frontier Safeguards?**

One from each cloud. Offering Enterprise Frontier Safeguards (EFS) to customers is in beta on five platforms, and two of them have their own setup path:

- **Amazon Bedrock (bedrock-runtime):** use its dedicated guide to apply and to set up EFS.
- **Claude Models on Google Cloud (Google managed):** use the Google Cloud setup steps for platforms in place of the standard steps.

The remaining three are the Claude API, Claude Platform on AWS and Claude Models on Google Cloud (Anthropic managed). If your company has a Business Associate Agreement (BAA) with Anthropic, EFS is not currently available on Amazon Bedrock or the Google-managed option.